**Prophecy DataGPT: an overview**

Prophecy DataGPT is a Claude plugin listed in the Claude marketplace. Its maker, Prophecy, describes it as "governed data work for business teams, right in Claude," and says that it gives answers a user can check and rerun.

The plugin starts from a division of labor. Business users, in Prophecy's account, already know which accounts matter, what "on track" means and where the numbers break. What slows them down is the data work behind an answer: pulling, cleaning and joining messy data across systems. Prophecy says DataGPT performs that work end to end, from raw data to finished analysis and reports, and that the user never has to leave the Claude conversation.

One example from Prophecy shows the idea in practice. A user asks, "Which regions are behind on pipeline this quarter?" DataGPT pulls CRM exports and warehouse tables, cleans and matches the records, and applies the user's rules. The answer comes back together with the visual workflow behind it. From there the user has three options: inspect any step, open the code, or say in plain language what should change.

The company presents the plugin as an extension of earlier work. Prophecy says that since 2017 it has built governed, code-backed data workflows for the world's largest enterprises, and that DataGPT brings that engine into the AI tools that teams already use.